`src_language` and `enable_lid` are fields that transcript media handshakes in Zoom Realtime Media Streams (RTMS) have supported since the March 2026 protocol changes, according to the zoom-rtms skill in the partner-built Zoom plugin of anthropics/knowledge-work-plugins. LID stands for Language Identification, and it is enabled by default. Supplying `src_language` together with `enable_lid: false` forces a fixed language, so the transcript does not switch languages automatically.